**Q: New to this. I have the User role on an Enterprise plan, and my API expects its key in an `X-Api-Key` header. How do I store it for Claude Code cloud sessions?**

Save it as a network secret on your own cloud environment. With the Admin or User role on a Team or Enterprise plan, the steps are:

1. Open the environment for editing and select its **Network secrets** row.
2. Select **Add secret**.
3. Enter the one host in **Host**, such as `api.example.com`.
4. Set **Secret type** to **Token**, which is for a key that travels in a request header, and paste the key in the **Token** field. The other type is **Username and password**.
5. Change **Header** to `X-Api-Key`, since your header isn't `Authorization`.
6. Select the form's **Add secret** button to save.